A lab researcher is tidying data folders in the Claude tab of Claude Desktop, working in **Manual** mode. One shell command never ran, and no approval prompt appeared for him to click. He asks the help desk whether he missed a dialog.

He may have missed nothing. In Claude Desktop 19.28495.1 or later, when the Claude API is the inference provider, a Claude tab session in Manual mode asks the Claude API to review Claude's shell commands and the sub-agents that Claude starts. A command that this review flags doesn't run, and nobody is asked to approve it.

The help desk can't disable the review for him, because no Claude Desktop setting turns it off. It applies even where `autoModeEnabled`, the **Allow Auto mode** setting, is `false`, and it includes a scheduled task's runs and chats where advanced file analysis is on.